**Worked example: formatting a support-bot template for test generation**

Suppose an Acme Corporation support prompt has two placeholders, `{{DOCUMENTS}}` and `{{QUESTION}}`, and you want Claude to invent realistic values for both. The Claude Cookbook notebook "Generate synthetic test data for your prompt template" (August 16, 2024) supplies the Python function `format_prompt_template_for_synth_evals(prompt_template, examples=None)` for this. It returns a meta-prompt: your template wrapped in a request to construct a test case with a full, complete value for each variable.

Called without examples, the function picks its no-examples version, which opens like this:

```
<Prompt Template>
{{PROMPT_TEMPLATE}}
</Prompt Template>
Your job is to construct a test case for the prompt template above. This template contains "variables", which are placeholders to be filled in later. In this case, the variables are:
<variables>
{{CONSTRUCT_VARIABLES_NAMES}}
</variables>
```

The slots are filled by chained string replacement:

```python
return (
    synth_test_data_prompt_template_without_example.replace(
        "{{PROMPT_TEMPLATE}}", prompt_template
    )
    .replace("{{CONSTRUCT_VARIABLES_NAMES}}", construct_variables_names(prompt_template))
    .replace("{{CONSTRUCT_VARIABLES_BLOCK}}", construct_variables_block(prompt_template))
)
```

The Acme text lands between the `<Prompt Template>` tags. `construct_variables_names` joins the variable names with newlines, so `DOCUMENTS` and `QUESTION` each get a line inside `<variables>`. `construct_variables_block` writes the output skeleton that sits at the end of the meta-prompt, with a pair of tags for each variable.

Now pass one example dictionary with a value for each variable. Because `examples` is non-empty, the function switches to the version containing an `<examples>` block and performs a fourth replacement, `.replace("{{EXAMPLES}}", examples_block)`. That block is built first:

```python
examples_block = "\n".join([construct_example_block(example) for example in examples])
```

`construct_example_block` turns one dictionary into an XML-formatted `<example>`, and several examples are joined by newlines.